Claude Tag read-only mode limits where people attach Claude Tag Bundles other than the on-call Bundle and a channel's own Bundle. For these other Bundles, attaching or detaching on a channel, group direct message, or workspace is refused. Deleting one while it's attached to a channel, group direct message, or workspace is also refused. Attaching or detaching it anywhere else, such as on the Slack defaults (Claude Tag's **Slack** page in claude.ai), is allowed. The Claude Tag API is in beta for Claude Enterprise organizations only.